**Q: Syntax for the chart command in the Data Analyst plugin?**

A: The create-viz skill in Anthropic's Data Analyst plugin is invoked as a slash command with this shape:

```
/create-viz <data source> [chart type] [additional instructions]
```

The data source comes first, followed by a chart type and any extra instructions. In practice the arguments can read as a plain sentence. One of the skill's own examples asks for a query and a chart together:

```
/create-viz Query the orders table and create a heatmap of order volume by day-of-week and hour
```

Another example is `/create-viz Show monthly revenue for the last 12 months as a line chart with the trend highlighted`. If you leave out the chart type, the skill tells Claude to recommend one.